Last year a media company's chief financial officer approved AI spending one request at a time. This year she created a yearly line for it, and she wants to know how far that moves the company. Anthropic's Enterprise AI Transformation Guide covers funding in the budget and resources dimension of its readiness matrix, which uses scores from 1 to 6. Project-based funding rates 1-2, called "Building foundation." An established annual AI budget rates 3-4, called "Growing capability." A secured multi-year investment rates 5-6, called "Transformation ready." Her change lifts the company from the first level to the second. The top level would require investment secured for multiple years. Budget and resources is one of eight dimensions whose scores are added up to determine the organization's readiness band.